A task that never resumed after a claude.ai usage limit reset may have lost its wait because the conversation was swapped, moved, or relaunched in the meantime. Sending the session to the cloud, to a background session, or to Claude Desktop has that effect. So do a `/restart` or `/tui` relaunch, a `/teleport` that pulls in a session, a `/resume` of a different session, a rewind or clear of the conversation, and an account switch through `/login`. In each case Claude Code ends its usage-limit wait, a feature of v2.1.234 and later, and leaves the task uncontinued.